**We ship one managed settings file to a fleet with mixed Claude Code versions. The `cc-plugin-agents-md@builtin` entry works on some machines and does nothing on others. Why?**

The plugin's ID changed. Before v2.1.285, the built-in plugin that reads `AGENTS.md` was called `agents-md@builtin`, and those versions ignored an entry under `cc-plugin-agents-md@builtin`. From v2.1.285 on, Claude Code accepts an entry under either ID. When earlier versions read the same settings file, use the old ID:

```json
{
  "pluginConfigs": {
    "agents-md@builtin": {
      "options": { "instructionFiles": "claude-md-and-agents-md" }
    }
  }
}
```

That entry sets **Project instructions**, here to read both `CLAUDE.md` and `AGENTS.md`. Reading `AGENTS.md` directly still requires v2.1.277 or later.